**Two overlapping requests on one server-held conversation**

Picture a chat backend where a user sends a second message while Claude is still answering the first. If the conversation lives in a message thread (Messages API beta, header `message-threads-2026-08-12`) and the backend fires a second continue request straight away, that request can be refused with a 400. Holding the second message until the first response completes, then continuing from that response's `id`, resolves it. When waiting isn't practical, the backend sends the whole conversation in a new create request. The code to match on is `thread_continue_in_flight`.